# Worked example: one `prompts/get` exchange in MCP

A user of a travel planner picks the "Plan a vacation" prompt, a template offered by a Model Context Protocol (MCP) server, and fills in its arguments. Under protocol version 2026-07-28, the client sends this JSON-RPC request:

```json
{
  "jsonrpc": "2.0",
  "id": 4,
  "method": "prompts/get",
  "params": {
    "name": "plan-vacation",
    "arguments": {
      "origin": "New York",
      "destination": "Barcelona",
      "departureDate": "2027-06-15",
      "returnDate": "2027-06-22",
      "budget": "3000",
      "travelers": "2"
    },
    "_meta": {
      "io.modelcontextprotocol/protocolVersion": "2026-07-28",
      "io.modelcontextprotocol/clientInfo": {
        "name": "example-client",
        "version": "1.0.0"
      },
      "io.modelcontextprotocol/clientCapabilities": { "elicitation": {} }
    }
  }
}
```

`params` has three parts. `name` selects the prompt. `arguments` holds only strings, which is why `budget` and `travelers` are quoted. `_meta` states the protocol version, identifies the client by `name` and `version`, and lists the client's capabilities, here elicitation.

The Travel Server replies as follows, with the message text shortened:

```json
{
  "jsonrpc": "2.0",
  "id": 4,
  "result": {
    "resultType": "complete",
    "description": "Guide through vacation planning process",
    "messages": [
      {
        "role": "user",
        "content": {
          "type": "text",
          "text": "Search for flights and hotels within the budget, and check the weather for the travel dates."
        }
      }
    ],
    "_meta": {
      "io.modelcontextprotocol/serverInfo": {
        "name": "travel-server",
        "version": "1.0.0"
      }
    }
  }
}
```

The reply contains no travel plan. It contains `messages`, which the AI application adds to the conversation for the model to follow. The result's `_meta` names the server that answered.

The message asks for a weather check, yet the `checkWeather` tool lives on a separate Weather Server. This works because the application exposes the tools of every connected server to the model, so a prompt from the Travel Server can lead to a call on the Weather Server.